A team records subagent transcripts under one Claude API account, and a second, unlinked account later tries to continue them. When those transcripts came from Claude Haiku 5.5, the model's saved thinking won't work in the second account, so each transcript should go back through the account that generated it. This is the account restriction on Claude Haiku 5.5 thinking blocks (content blocks of type `thinking`), which are usable only by their producing account or one linked to it. Outside this store-and-replay-elsewhere pattern, the restriction makes no difference.